**`error.details.error_code` in Update Slack Channel**

`error.details.error_code` is the response-body field where Update Slack Channel, the beta Claude API endpoint that changes a Slack channel's Claude Tag settings, reports its specific error codes. One such value is `claude_tag_writes_not_enabled`, which comes with HTTP status 403. The endpoint's own codes are not the only possible failures, because it can also return the general HTTP errors of the Claude API.